**I'm testing SPIFFE federation for the Claude API. I SSH'd into the node, ran `spire-agent api fetch jwt`, and got `no identity issued`. Is my registration entry broken?**

Check where you ran it first. The SPIFFE Workload API attests the process making the call, and an unattested host shell gets `no identity issued`. It is the failure people hit most often when verifying a Workload Identity Federation setup with SPIFFE.

On Kubernetes, run the command inside a pod that meets the registration entry's selectors and has the agent socket mounted; `kubectl exec` is one way in. On a VM or bare-metal host, run it as the user or process described by the entry's `unix:` selectors.